Letting a Claude Desktop chat control Chrome takes a setup in Settings plus a step in every conversation. The per-conversation step exists because the entry in the chat's "Connectors" drop-down is off by default and has to be switched on by hand each time. To get that entry into the drop-down, open "Settings" from your initials at the lower left, click "Configure" for Claude in Chrome, and turn the connector's toggle on. The Claude in Chrome extension must also be downloaded and installed if it is not yet present.